**What can be changed and what can only be read**

An administrator reviewing Claude's GitHub access usually wants to separate write permissions from view-only ones. Six permissions are limited to reading: Statuses, Metadata, Merge queues, Members, Dependabot alerts, and Administration. Nine allow both reading and writing: Workflows, Repository hooks, Repository creation, Pull requests, Issues, Discussions, Contents, Checks, and Actions. This is the access you grant by installing the Claude GitHub App, the app shared by the Claude Code GitHub Action, Code Review, and auto-fix for pull requests in cloud sessions.